**Our build server has no full domain name, only `buildbox` and an IP. Can a Claude Tag credential target it?**

Not by either of those. The Claude Tag API (beta, Claude Enterprise organizations only) refuses three malformed kinds of entry in `allowed_hosts`, the hosts that receive the secret: an IP address, a name with no dot, and a host written with a scheme or port. You need a dotted host name on its own, such as `build.example.com`.

The `path_prefixes` list has format rules too. Each prefix must start with `/`, so `v1/jobs` fails, and `/` alone is refused. To match every path, leave the list empty. If the API refuses any field in a request that adds a credential, it stores nothing.